**Costing a catalog job from the full price list**

A furniture marketplace wants to rewrite thousands of product descriptions with the Claude API. The developer keeps a cost spreadsheet with two numbers per model, copied from a coworker's chat message, and it says nothing about bulk work or reused prompts.

The Claude Platform Pricing page, at `https://platform.claude.com/docs/en/about-claude/pricing`, holds the full price list for Claude models, including batch discounts and prompt caching rates. Those are the missing columns.

For Claude Fable 5, input costs $10 and output $50 per million tokens (MTok). The Batch API takes 50% off both. A 5m cache write is $12.50 / MTok, a 1h cache write is $20 / MTok, and a cache read is $1 / MTok. Cache read rates differ by model: 10% of base input on Claude Fable 5, but 2.5% on Claude Fable 5.2. Each spreadsheet row should therefore use that model's own listed rates.